`ERROR:root:XML parsing error: mismatched tag` is a message logged during the recorded end-to-end evaluation in the July 2024 Claude Cookbook guide "Retrieval augmented generation". In that evaluation a judge model, Claude 3.5 Sonnet, returned each verdict as XML with an `<explanation>` and an `<is_correct>` value. The error appeared on a judge response whose explanation text mentioned tags such as `<examples>`, `<thinking>` and `<answer>` without closing them. The run did not stop, and the evaluation moved on to the next question.

```
ERROR:root:XML parsing error: mismatched tag: line 9, column 182
```